Debugger is a specialist agent included in the Pixeltable plugin, which appears in the Claude marketplace. Its job is to diagnose Pixeltable pipelines that are failing or stale. It uses two methods for this: CLI (command-line interface) inspection and SDK (software development kit) validation. It is one of two agents in the plugin, the other being the Pipeline Architect.